A moving company's quote-comparison agent keeps a global variable for "current page" so its approval step can say where Claude is. The variable is often stale, and it crashes on blank tabs.

That bookkeeping is unnecessary with the Claude SDK browser toolset, in beta for Python and TypeScript on models such as `claude-opus-5-5`. The `confirm` callable receives a `BetaConfirmContext` holding `member`, `input`, and `tab_url` (TypeScript: `tabURL`).

```python
from anthropic.tools.browser import BetaConfirmContext

def describe(context: BetaConfirmContext):
    return context.member, context.tab_url, context.input.to_dict()
```

```typescript
import type { BetaConfirmContext } from "@anthropic-ai/sdk/helpers/beta/toolsets";

const describe = (ctx: BetaConfirmContext) => [ctx.member, ctx.tabURL, ctx.input];
```

Python converts the input with `to_dict()`, whereas TypeScript uses `ctx.input` as is. A tab may have no URL, so the callable must handle that case. Escape characters outside printable ASCII in the URL and input before showing them to anyone.